**Questions and answers: AppFolio, Amazon Bedrock and Claude**

These answers draw on Anthropic's customer case study of AppFolio, a software company whose platform for property managers includes Realm-X, an embedded generative AI solution that uses Claude.

**How does AppFolio access Claude?**
It chose to implement Claude through Amazon Bedrock.

**Why did it choose that route?**
Chief Scientist Christfried Focke named two considerations: "The security part is very important, as well as being able to test models quickly." He added, "Amazon Bedrock lets us test new models the day they're released. It's become an essential part of our development process."

**What did AppFolio have in place internally?**
It followed a platform-first AI strategy, centralizing critical functions like ML ops, security, and data governance so that any team could build on them safely. The case study says this infrastructure, combined with Amazon Bedrock's capabilities, lets AppFolio rapidly test and deploy new AI features.

**Do AppFolio's developers have to be machine learning specialists?**
Focke said of the platform, "It's made it less onerous on our developers who may not be ML experts." He continued, "They can now implement AI in a safe and sustainable way, which has really accelerated our impact to customers."

**What did the deployment achieve?**
The case study reported that adoption rates tripled because of Claude 3 Haiku's faster response times, and that AppFolio processed over half a million AI-suggested responses. It also reported an average cut of 26 seconds in message response time and an average saving of 11 hours weekly on communications for property managers.